# Decision Guide: How to Declare a Python Tool's Schema

A tool's schema is the JSON Schema description of its parameters. How you supply it in Python depends on which SDK you are building with.

**You are building a Model Context Protocol (MCP) server.** Use the MCP Python SDK, one of the official SDKs that the MCP project maintains for servers and clients across multiple programming languages. You define tools with the `@mcp.tool` decorator and write no schema yourself, because the SDK generates it from the function signature. It also keeps boilerplate to a minimum and takes care of type validation and error handling.

**You are defining a custom tool with the Claude Agent SDK.** Use that SDK's own `@tool` decorator, which is separate from `@mcp.tool`. It expects an explicit `input_schema` argument in place of pydantic `Field` annotations on the signature. In Python, a second choice follows:

- For parameters that need only a name and a type, pass a dict that maps names to types, such as `{"latitude": float}`. The Agent SDK converts it to JSON Schema for you.
- For enums, ranges, optional fields or nested objects, pass a full JSON Schema dict.

| Situation | Decorator | Where the schema comes from |
|---|---|---|
| MCP server tool | `@mcp.tool` | Function signature, generated automatically |
| Agent SDK tool with simple parameters | `@tool` | `input_schema` as a name-to-type dict |
| Agent SDK tool with enums, ranges, optional fields or nesting | `@tool` | `input_schema` as a full JSON Schema dict |

For instance, an Agent SDK tool whose latitude may be any float fits the short dict, while one that restricts latitude to a range needs the full form.